`client.beta().organization().claude_tag().slack_channels()` manages Claude Tag Slack channels in the Anthropic Rust SDK, as part of the beta namespace. `create(SlackChannelCreateParams)` calls `POST /v1/organizations/claude_tag/slack_channels`. For a single channel, `retrieve(SlackChannelRetrieveParams)` sends `GET` and `update(SlackChannelUpdateParams)` sends `POST` to `/v1/organizations/claude_tag/slack_channels/{id}`. Awaiting any of these three methods returns `BetaClaudeTagSlackChannel`.

```rust
// params: SlackChannelCreateParams
client.beta().organization().claude_tag().slack_channels().create(params).await
// returns BetaClaudeTagSlackChannel
```